# Outcomes in the event list of a Claude Managed Agents session

In Claude Managed Agents, a beta part of the Claude API, an outcome is a statement of what the agent should produce together with a way to grade the result. A client sets one by sending a `user.define_outcome` input event. The session's event list, available from List Events (`GET /v1/sessions/{session_id}/events`), then contains an echo with the same type.

The echo repeats the `description` from the input and adds something the client did not supply: `outcome_id`, an `outc_` ID generated by the server. This ID ties the outcome's records together. The `span.outcome_evaluation_*` events that come afterward refer to it, and so does the session's `outcome_evaluations` list.

Two further fields describe how grading works. `max_iterations` counts the evaluate-then-revise cycles that run before giving up. Its default is 3, and it cannot exceed 20. `rubric` says how to grade the outcome and takes one of two forms, `BetaManagedAgentsFileRubric` or `BetaManagedAgentsTextRubric`. At present a file rubric is resolved to its text content, yet clients should be written to handle either variant.

Each evaluation cycle is bracketed by `span.outcome_evaluation_start` and `span.outcome_evaluation_end`. Between these two, the session periodically emits `span.outcome_evaluation_ongoing`, a heartbeat carrying `iteration` and `outcome_id`. The heartbeat exists so that a client can distinguish an evaluation that is actively running from one that is stuck.

All four types are valid values of the `types[]` filter, so one request can retrieve only outcome activity:

```
GET /v1/sessions/{session_id}/events?types[]=user.define_outcome&types[]=span.outcome_evaluation_start&types[]=span.outcome_evaluation_ongoing&types[]=span.outcome_evaluation_end
```